`sandbox_egress_restricted` is an error code that the Claude API's Create Service Account endpoint (`POST /v1/organizations/service_accounts`) can return. It comes with HTTP status 403. The code appears in the response body as the value of `error.details.error_code`. It is not the only possible failure, because the endpoint can also return the general HTTP errors that any method of the API can produce.